**Q: Incident agent in Anthropic's Cooking with Claude SRE session: can it open PRs, and who signs off?**

It can, and a person does. In Anthropic's webinar "Cooking with Claude: Building an SRE Incident Response Agent," the agent is built with Claude Managed Agents and given custom tools, which are tools handled by the developer's own application. Those tools let the agent open a pull request (PR), and they gate that action behind a human's final call. The webinar lists the general technique among its lessons: how to gate a destructive action behind human approval.